**If I run the whole Claude Managed Agents server myself, does the conversation ever leave my infrastructure?**

It does, on model calls. With self-hosted Claude Managed Agents, you store each session's transcript, meaning its history, yourself. To get a reply, however, the server carries the conversation so far to your inference provider, the service that answers its model calls. That includes prompts, tool inputs, and tool results.

What's retained from those calls is set by the terms for that provider. For the Claude API, it's your organization's data retention agreement and settings with Anthropic. For Amazon Bedrock or Claude Models on Google Cloud (Google managed), it's your agreement with that cloud provider. Some models also have their own retention requirement wherever they're offered.